A setup runbook is being drafted at a laundromat chain's support bot project. Step one says "generate an admin key", and step two says "flip on the audit export". A reviewer suggests that the steps are backwards.

The reviewer is right. Access Transparency events, Claude Platform's records of Anthropic personnel viewing covered content, are read from the Compliance API Activity Feed. An Admin API key created before the Compliance API was turned on can't read that feed. The corrected runbook reads:

1. Turn on the Compliance API.
2. Create the Admin API key.
3. Read the Activity Feed, filtering on `activity_types[]=anthropic_access`.

A team that already followed the old order needs a fresh Admin API key for this job. The alternative is a Compliance Access Key, the other credential that can read the feed.